The `vendor-ai-review` skill in Anthropic's claude-for-legal repository tells Claude to end its review of vendor AI terms with a next-steps decision tree, following the `## Outputs` part of the plugin's CLAUDE.md. Five default branches serve as a starting point rather than a lock-in: draft the X, escalate, get more facts, watch and wait, and something else. Claude is to customize the options to what the review just produced. In the skill's words, "The tree is the output; the lawyer picks."